**Making a whole marketplace available in one call**

An administrator who wants every plugin in an organization-owned marketplace to be `available`, including ones nobody has added yet, can set that once at the marketplace level in Claude Enterprise. Plugins holding their own organization-wide setting keep it; the rest show the new value in `organization_installation_preference`. The Plugins API request is `POST /v1/organizations/plugin_marketplaces/{marketplace_id}`, whose required and only updatable field is `default_installation_preference`. In Python, with a `write:plugins` key:

```python
import anthropic

client = anthropic.Anthropic()

marketplace = client.organization.plugin_marketplaces.update(
    "marketplace_01VbNcMxZaSdFgHjKlQwErTy",
    default_installation_preference="available",
)
print(marketplace.default_installation_preference)
```